Questions about an industry rather than a single company match the Draup tools prefixed `ecosystem_`. Spending and priorities appear in the names `ecosystem_get_vertical_it_spend` and `ecosystem_get_vertical_key_priorities`, and outsourcing appears in `ecosystem_get_vertical_outsourcing_vendors` and `ecosystem_get_vertical_outsourcing_customers`. The group also holds `ecosystem_get_vertical_organization_top_employers`, `ecosystem_get_vertical_organization_top_startups`, `ecosystem_get_organization_increasing_workforce` and `ecosystem_get_organization_decreasing_workforce`. These tools belong to Draup for Sales, listed in the Claude marketplace.